**Q: So the commercial-legal practice profile is a YAML config built from my interview answers?**

Neither part is right. The `cold-start-interview` skill of the commercial-legal plugin, in Anthropic's claude-for-legal repository, tells Claude not to write YAML. The practice profile, which records your team's contract playbook, is prose with occasional tables, because users edit it "in a text editor, not a schema validator." Your answers are also only one input. The skill tells Claude not to skip the seed documents, the recent signed agreements it asks you for. Its reasoning is that the interview shows what the team thinks its playbook is, while the signed agreements show what the playbook actually is, and it says both matter.